**Send test** sits on the page of a Claude OpenTelemetry destination, which the Console opens after you save the destination. (A destination is the configuration that sends Claude API spans to an observability platform.) Clicking the button produces a message with one of two results: the destination received the test span, or the delivery failed, in which case the message says how. To confirm from the other side, search the observability platform for the test span by its name, `anthropic.test`.